A zero data retention (ZDR) setting, or organization retention below 30 days, makes every request to certain models return a Claude API 400. The affected models are Claude Fable 5, 5.1 and 5.2, Claude Mythos 5, 5.1 and 5.2, and Claude Opus 5.6 unless the organization is authorized. The payload is not at fault. A model without the requirement avoids the error:

```json
{"model": "claude-opus-5-5"}
```

The other path is for the user to choose to turn retention on.